**Q: I'm new to this. What's the smallest iframe tag I can start from to show my Zoom meeting page?**

The Web SDK Embedding guide in the Zoom plugin for Claude, a partner-built plugin in Anthropic's knowledge-work-plugins repository, gives this minimal iframe configuration for a page that runs a Zoom web SDK:

```html
<iframe
  src="https://your-zoom-app.com/meeting"
  allow="camera; microphone; display-capture"
  sandbox="allow-scripts allow-same-origin allow-forms"
></iframe>
```

Besides `src`, it has two attributes. The `allow` attribute lists three features separated by semicolons: `camera`, `microphone` and `display-capture`. The `sandbox` attribute lists three tokens separated by spaces: `allow-scripts`, `allow-same-origin` and `allow-forms`. Replace the example `src` with the address of your own meeting page.